`releases.claude.com` hosts Anthropic's site safety list, which the built-in browser of Claude Desktop on third-party (3P) deployments checks public site addresses against. Administrators who enable that browser with the `builtinBrowserEnabled` key should allow `releases.claude.com` through the firewall. If a check fails, users can still browse, but Claude's page tools stay off for that site.